A recipe app's release checklist prints the name of the tool set that Claude uses in the kitchen-testing Slack channel. The current code loops through every tool set in the organization until it hits the ID stored in a config file.

The loop is unnecessary when the ID is known. The tool set is a Claude Tag Bundle, a named set of access, and one Bundle can be read directly by sending its ID, which starts with `capp_`. In the Python SDK the method is `retrieve`:

```python
import anthropic

client = anthropic.Anthropic()

bundle = client.beta.organization.claude_tag.bundles.retrieve(
    "capp_011CZkZjLP1cWxj5EtMmdgbq"
)

print(bundle.display_name)
```

Reading requires an Enterprise Admin API key in `ANTHROPIC_API_KEY` with the `read:claude_tag` scope. The call is part of the Claude Tag API, which is in beta and offered only to Claude Enterprise organizations.